**Keys for Claude Code's inline history search**

The inline history search of Claude Code's classic renderer looks through prompts from all projects. During that search, Enter executes the selected command, Escape or Tab accepts the selection, and Ctrl+C cancels. The actions behind those keys are `historySearch:execute`, `historySearch:accept` and `historySearch:cancel`, and they work nowhere but this inline search. Ctrl+R advances to the next match through `historySearch:next`. All four are configured under the `HistorySearch` context in `~/.claude/keybindings.json`.